**`JSONOutputFormat::with()` and `OutputConfig::with()` in the Claude PHP SDK**

`JSONOutputFormat::with()` wraps a raw JSON schema, written as a PHP associative array, for structured outputs, the Claude API feature that makes Claude's response follow a schema sent with the request. Its result goes into the `format` argument of `OutputConfig::with()`, and that value is passed as the named argument `outputConfig` of `$client->messages->create()`.

```php
$message = $client->messages->create(
    maxTokens: 1024,
    messages: [['role' => 'user', 'content' => 'Extract the name: John Smith wants a demo.']],
    model: 'claude-opus-5-6',
    outputConfig: OutputConfig::with(format: JSONOutputFormat::with(schema: [
        'type' => 'object',
        'properties' => ['name' => ['type' => 'string']],
        'required' => ['name'],
        'additionalProperties' => false,
    ])),
);
```